**Half the token price means half the bill, doesn't it?** *I'm pitching a move to a lower-priced Claude model for our ticket classifier, and the math looks obvious.*

The token price is only one input. Spend on the Claude API should be judged by cost per completed task, meaning what you pay to get one job actually done. When a low-priced model gets a ticket wrong, you pay three times: for the tokens of the failed attempt, for the retry, and for whatever the error costs further down the line, such as a misrouted ticket that someone has to fix. Before you pitch the move, count how many tickets each model classifies correctly and what each correct result costs once failures are included.